A `tool_result` block is how an application on the Claude API hands a tool's output back to Claude. Instructions that appear inside this block do not get the standing of instructions sent in a `user` turn. Claude is trained to regard them as potentially untrusted third-party content, meaning a possible prompt injection. As a consequence, Claude may flag the tool result, decline to act on it, or ask the user to confirm the instructions.